**Which file formats can I get out of Claude Design? I thought it was link-only.**

Claude Design isn't limited to links. Export offers three kinds of output, depending on how much of the design you need:

- A single artboard, meaning one screen, can be saved as a PNG, a PDF or an HTML (.zip) file.
- The entire prototype can be saved as one HTML web page, which you get from Share > Export.
- All of the artboards can be combined into one PDF.

For one mockup of a settings page, a PNG or PDF of that artboard does the job. For a multi-screen checkout flow, choose the web page or the combined PDF. Exported files are the route for anyone who can't open your shared link.